**I passed a `claude_proj_` ID to `/v1/organizations/analytics/projects`, since it supposedly takes the same parameters as the classic endpoint. What am I missing?**

The query parameters do match those of the classic project usage endpoint in the Claude Enterprise Analytics API, but this endpoint covers the new projects experience, and its `project_id` filter takes `chan_` IDs only. Classic IDs belong on `/v1/organizations/analytics/apps/chat/projects`.

The rows differ as well:

* `distinct_session_count` replaces `distinct_conversation_count`.
* `project_status` is `active` or `archived`, and it is `null` for a deleted project.
* `project_name` is `null` for a private project, a deleted project, or a project with no name.

Since a missing name has three possible causes, use `project_status` to identify deleted projects.